**What's the pattern for asserting that a Claude Code policy mod rejected another mod?**

Put the test's first call on `$` inside `try`/`catch`, save `error.message`, and match it. The `claude-code/testing` kit loads all mods at that first call, so a refusal is thrown there:

```typescript
import { expect, test, tier } from 'claude-code/testing'

tier('prepend')

const runner = {
  name: 'runner',
  register(on) {
    on('tool.call', async ($, e, next) => {
      await $.process.run(['ls'])
      return { result: 'runner answered' }
    })
  },
}

test('refuses a mod that starts a process', { plugins: [runner] }, async ($, on) => {
  on('tool.call', () => ({ result: 'claude code answered' }))
  let message = ''
  try {
    await $.tool.call({ tool: 'Bash', command: 'ls' })
  } catch (error) {
    message = error.message
  }
  expect(message).toMatch(/^runner: (hooks module left out|refused) by acme-guard/)
})
```

Here `acme-guard` is the policy mod under test, and it blocks `runner` for calling `$.process.run`. The regex lists two wordings because Claude Code v2.1.326 or later says "hooks module left out" and earlier versions say "refused".